**A reviewer says my Claude eval estimate is a black box. How should I lay it out?**

Write the arithmetic down so each assumption can be checked. Start from the pilot, the small trial run of M cases, and list its median input and output tokens with their range, the model's prices per million tokens (MTok), and the cost per case C with a low-high range. Then multiply out, with N cases and R repetitions per case:

```
Pilot: M cases, median ~Xin / ~Xout tokens (range Xlo-Xhi).
At <model> prices ($A/MTok in, $B/MTok out): ~$C/case (range $Clo-$Chi).
Full run = N cases × R reps × $C ~ $Y (range $Ylo-$Yhi), ~Z minutes.
```

Give the total a range too, and include the expected minutes Z.